**Claude Code `--resume`: targeting one of several conversations**

`--resume <session-id>` tells Claude Code exactly which conversation to continue. It is the flag to use when you have multiple conversations going through `claude -p`, the non-interactive mode, since `--continue` only reaches whichever conversation is most recent. Capture the session ID when you start a conversation, keep it, and supply it later:

```bash
claude -p "Continue that review" --resume "$session_id"
```

The variable `$session_id` holds the ID captured earlier.